**Q: I'm a hiring manager and I also run goal setting for my team. Would Claude connected to BambooHR help with both, or is it just an employee directory?**

It reaches both of those jobs. The BambooHR listing in the Claude marketplace says that Claude can review applicants and see where each one sits in the hiring pipeline. For goal setting, Claude can create goals and milestones or update existing ones, so it writes to goals as well as reading them. Employee lookup is one of several areas that the connection covers, alongside time off, HR reports, hiring and goals. All of this work runs as the BambooHR user who connected and under that account's access.